Three habits shape a C# loop that saves the files of a Claude Managed Agents session (beta): visit every listed entry, pass over those that can't be downloaded, and keep names chosen by the agent or uploader out of local paths. They translate to `Paginate()`, a test on `Downloadable`, and a path built from `file.ID`. The `Filename` can still be printed so that a person can match IDs to names.

```csharp
var outDir = Directory.CreateDirectory(Path.Combine("session_files", session.ID));
var files = await client.Beta.Files.List(new() { ScopeID = session.ID, Betas = ["managed-agents-2026-04-01"] });
await foreach (var file in files.Paginate())
{
    if (file.Downloadable != true) continue;
    using var download = await client.Files.Download(file.ID);
    await using var target = File.Create(Path.Combine(outDir.FullName, file.ID));
    await (await download.ReadAsStream()).CopyToAsync(target);
    Console.WriteLine($"{file.ID} {file.Filename}");
}
```